**What's the full procedure for picking a subagent back up from my own code?**

Resuming a subagent programmatically in the Claude Agent SDK takes three steps:

1. During the first `query()`, extract `session_id` from the streamed messages.
2. Parse `agentId` from the text of the Agent tool result, which contains `agentId: <id>` once the subagent completes.
3. Run a second `query()` that passes the session ID as `resume` and includes the agent ID in the prompt.

The option is written `resume: sessionId` in TypeScript and `resume=session_id` in Python's `ClaudeAgentOptions`. For a custom agent, pass the same definition in `agents` both times. The built-in `Explore` and `Plan` agents can omit the ID from the result text, so choose a custom agent or `general-purpose` for work you plan to resume.